**Which side sends which action message**

A chat client that shows one-click action buttons has to learn which templates exist, receive the actions that the agent proposes, ask for one to run, and hear the outcome. The email-agent demo in Anthropic's claude-agent-sdk-demos repository, written in TypeScript for the Claude Agent SDK, covers these needs over WebSocket in its Actions Specification (v2). The request to run an action is the only client-to-server type, and its name is `execute_action`. The other three needs are met by server-to-client types: `action_templates`, `action_instances` and `action_result`.

```typescript
type: "execute_action"    // client to server
type: "action_templates"  // server to client
type: "action_instances"  // server to client
type: "action_result"     // server to client
```